"Discover and plan" is the name that Anthropic's Claude Science product guide gives to early-stage research. The guide describes this stage as reading, reconciling and designing across three bodies of material: the literature, public databases and the lab's prior results. It says Claude Science compresses that cycle. One of the listed use cases is literature review and synthesis across primary sources, in which the background reviewer verifies the citations.